Creating a Claude Managed Agents agent on Amazon Bedrock requires the caller to sign in as an IAM role. The reason is that a create-agent request must name a role for the agent's sessions, and no other kind of caller can send one. With the Anthropic Terraform provider, the condition applies to the `anthropic_beta_bedrock_agent` resource, where that role is sent in the required `execution_identity` argument.